The Finance plugin is optional for intercompany reconciliation in Claude Cowork. Where an admin manages plugins and has not yet made it available, a user can skip installing it. A prompt that asks Cowork to reconcile two subledgers, sort the differences and draft journal entries works without the plugin. When it is available, it adds `/journal-entry` and seven other close-week skills as a starting point.